`dispatcher.retentionDays` is a setting, counted in days, that bears on whether idle sessions keep their `/workspace` files in a Kubernetes deployment of self-hosted Claude Managed Agents. Its days restart from zero after an agent's pause only if the dispatcher recorded that pause. The dispatcher checks every 5 minutes, and it records a pause only while `dispatcher.retentionDays` is above `0`.